Lucía is connecting a home-grown network monitor at a university to PagerDuty. Her tool labels problems in its own words, from "emergency" down to "notice", and she has to decide what to send for how serious each one is.

Her labels need translating into a fixed list. In a PagerDuty Events API v2 `/v2/enqueue` event, the `severity` field sits inside the `payload` object, and the endpoint reference of the pagerduty-api skill in claude-tag-plugins gives it four possible values:

```
"severity": "critical" | "error" | "warning" | "info",
```

Since "emergency" and "notice" are not among them, Lucía builds a small mapping from each of her monitor's labels to `critical`, `error`, `warning` or `info`. Her script then places the chosen value in `payload`, next to fields such as `summary` and `source`.